Months ago, a public library's IT staff pasted their on-premise Kubernetes cluster's keys into the Claude Console so the reading-list recommender could reach Claude. Today its token exchanges return `401` `authentication_error`, and they want the likeliest suspect first.

With Workload Identity Federation (WIF), Anthropic validates a pod token's signature against the JWKS, the key set belonging to the federation issuer. A mismatch in those keys is the leading Kubernetes-side cause of failed exchanges. Pasted keys mean `inline` mode, where updating the issuer is the library's job whenever the cluster rotates its service account signing key. That is rare, typically only during cluster upgrades, but exchanges fail until the new keys are pushed.

After checking the deny reason at `https://platform.claude.com/keys/workload-identity?tab=history`, pull current keys from inside the cluster:

```bash
kubectl get --raw /openid/v1/jwks
```

Update the federation issuer with the contents of the `keys` array, omitting the outer wrapper.